**Editing a file while the agent works**

Priya maintains a recipe website and runs a Claude Agent SDK agent for long refactoring jobs. Sometimes she fixes a template by hand after Claude has already edited it. She was about to write code to tell Claude about such edits and to remind it to keep its to-do list current.

Claude Code already sends both as system reminders, meaning messages it adds to the conversation alongside her own prompts. A file-changed note tells Claude that a file it edited earlier has since changed on disk, which covers her template. A task list nudge prompts Claude to update the task list when it hasn't touched the list for several turns. The nudge has a condition: it appears only in a session that has the task-tracking tools, so a session without those tools never receives one.